An attorney at a software company doubts that any questionnaire can capture how her team really decides on launches; what people say they block and what they block in practice often differ. The `cold-start-interview` skill in the `product-legal` plugin of anthropics/claude-for-legal works from the record instead. It tells Claude to take 10 past launch review documents as seed docs, pulled from the launch tracker or from Drive, and to read all of them. From those reviews Claude builds a risk calibration table based on what actually blocked a launch versus what shipped. Before she relies on it, the skill has Claude show her the table for confirmation, so she can check that the inferred pattern matches her practice.